**Q: Where do the file methods live in `@anthropic-ai/sdk`? And which header turns them on?**

They're on `client.files`, and no header is needed. The Claude Files API has left beta, so a plain `Anthropic` client calls it directly. What you do need is version 0.119.0 or later of the TypeScript SDK.

```typescript
import Anthropic, { toFile } from "@anthropic-ai/sdk";
import fs from "fs";

const client = new Anthropic();

const uploaded = await client.files.upload({
  file: await toFile(fs.createReadStream("report.pdf"), undefined, {
    type: "application/pdf",
  }),
});
```

If your project pins an SDK release older than 0.119.0, upgrade it before writing code like this. The Files API isn't offered on Amazon Bedrock or Google Vertex AI.